**What results should my integration test expect when it replays Claude Sonnet 5.5 or Claude Haiku 5.5 thinking to Claude Opus 5.5?**

Use the Claude API preserved-thinking behavior observed on 2026-10-14 as your reference, with two cases. When the history was unchanged, a block from Claude Sonnet 5.5 or from Claude Haiku 5.5 replayed to Claude Opus 5.5 gave `[]`, an empty report with nothing dropped. After the first user message was edited, the block was dropped as `prefix_binding_mismatch`. The second result came from the prefix check, which tests whether the conversation before a thinking block is unchanged. Claude Opus 5.5 applied it even though a different model had produced the block.